**Most of my week goes into fleet reports and dashboards. Which parts of the MyGeotab MCP plugin for Claude look relevant to that work?**

Eight of the 24 tools on the MyGeotab MCP listing in the Claude marketplace are named for reports and dashboards. Five carry "Report" in the name: `GetReportData`, `GetReportSchedules`, `GetReportStorageFile`, `GetReportStorageFileFromCloud` and `GetReportTemplateWithoutDetails`. Two refer to dashboards, `GetDashBoard` and `GetDashboardJson`, and their capitalization differs: the first has a capital B and the second does not. The eighth is `GetExcel`. The listing also says that the plugin, which brings live MyGeotab data into Claude, lets you generate reports without leaving the conversation.